**Q: We keep our case data in MongoDB Atlas. I assumed a Claude Managed Agent could only use it for lookups, and we'd need a second database for decisions and audit logs. True?**

No, one cluster can do all of it. The Claude Cookbook recipe "Fraud Review Agent with MongoDB Atlas and Claude Managed Agents" (June 2026) gives Atlas three jobs for a Claude Managed Agent: retrieval engine, graph store, and system of record.

Its worked example is a human-in-the-loop fraud-review agent, meaning that a person takes part in the review. That agent records its decisions and an append-only audit trail in the same Atlas cluster. The recipe also shows three credential-safe ways to connect the agent to Atlas.